Changing the attribute contract in PingFederate does not change what SCIM provisioning sends to Claude, because the outbound SCIM channel and the SP connection must be edited separately. Both need one shared LDAP or data store attribute as the email source, set on the sign-on side in Attribute Contract Fulfillment. Any custom IdP adapter must carry the canonical email attribute in its contract and map it on to the SP connection. Aligning these layers, then running a full sync, fixes the SSO/SCIM email mismatch for Enterprise and Console organizations using SCIM.